An infrastructure engineer at a logistics company is writing the configuration file for a service that will summarize delivery notes with Claude. His team uses Claude Platform on AWS, and he needs the address for requests and a place to put the region.

For the beta Create a Message endpoint of the Messages API, which takes a list of input messages and returns the model's next message, Claude Platform on AWS uses this URL:

```
https://aws-external-anthropic.$AWS_REGION.api.aws/v1/messages
```

The AWS region is part of the hostname, between `aws-external-anthropic` and `api.aws`. The path is `/v1/messages`, and the method is `POST`. He stores the region once in the `AWS_REGION` variable and builds the hostname from it. The same variable also appears in curl's request-signing option, `--aws-sigv4 "aws:amz:$AWS_REGION:aws-external-anthropic"`, so one setting feeds both places.